**How to open and edit a connected tool in Claude**

These steps use interactive connectors, which display a connected tool inside Claude. They follow the update that Anthropic described in the Claude changelog.

1. Check that your account has the new Claude, which combines chat and Cowork. The update is part of it and appears only once your account has it. Anthropic said it was rolling out on every plan, on the web and in the Claude desktop app.
2. Open the tool. You do not have to write a prompt first, because a connected tool can be opened directly.
3. Choose a layout. If the connector supports it, the whole tool opens next to your conversation or in full screen rather than as a small live view.
4. Open the page, row or file you want changed, and tell Claude what to do. For example, with a row open, you might ask Claude to update it.
5. Approve the action. The approval works just as it does for a connector's other actions, and the change appears in the tool as Claude makes it.
6. Pin the tools you reach for most, so that they are available from your sidebar and from the + menu.